**I heard Claude Haiku 5.5 locks thinking to an account, and now I'm nervous. When does that actually bite? We keep an archive of old transcripts for regression runs.**

It affects one pattern: storing conversations and later replaying them through a different account. Thinking blocks (the `thinking` content blocks in Claude API responses) from Claude Haiku 5.5 work only in the account that produced them or in an account linked to it. If your regression runs use the same account that generated the transcripts, the restriction never comes into play.

Should the archive have been produced under one account while the tests run under another, unlinked one, send each transcript back through its originating account. With transcripts from several accounts, that means tracking which account produced each conversation.